**FAQ: how many tool calls can one Claude API response contain?**

*Can Claude ask for several tools at once?*
Yes. Unless told otherwise, Claude may put multiple tool calls into a single response.

*Which parameter governs tool use?*
`tool_choice` does. It takes `{"type": "auto"}` (the default, where Claude decides whether a tool is needed), `{"type": "any"}` (at least one tool), `{"type": "tool", "name": "..."}` (one specific tool) or `{"type": "none"}` (no tools).

*How do I cap a response at one call?*
Add `disable_parallel_tool_use` to whichever `tool_choice` value you send:

```json
{"type": "auto", "disable_parallel_tool_use": true}
```

Claude then uses at most one tool per response, so a response can hold zero calls or one.

*Can I get exactly one call?*
That depends on the model. "Exactly one" comes from pairing the flag with `any` or `tool`, the two values known as forced tool use. Claude Fable 5.1 and 5.2, Claude Mythos 5.1 and 5.2, Claude Opus 5.5 and 5.6, and Claude Sonnet 5.5 and 5.6 reject both values with a 400, so the pairing is unavailable on them. With `auto`, the flag still works on those models and still means at most one call.

*What is the closest substitute on those eight models?*
Send `auto` with the flag, and write the expectation into the prompt, for example "Use the get_weather tool to answer". The flag supplies the ceiling. Your code has to supply the floor, because `auto` gives no guarantee of a call: check whether the response contains one, and retry the request when it doesn't.